**Do I need a second subscription to get Claude in my terminal?**

*I pay for Claude Pro and mostly write reports with it in the browser. A coworker keeps mentioning "Claude Code." What is that, and is it another bill?*

It's already part of what you pay for. An individual Pro, Max, or Ultra subscription covers two products. One is Claude on the web, desktop, and mobile apps, suited to writing, research, and analysis. The other is Claude Code, a coding tool that puts Claude models directly in your terminal or a supported IDE. With Claude Code you hand off complex coding tasks while keeping transparency and control over the work. Keep the browser for your reports and use Claude Code for terminal-based coding workflows. Team and Enterprise organization members have separate instructions.